**`NullStruct`, `Optional.empty()`, `Nullable::Null` and `extraBodyParams`**

These four constructs are how the Go, Java, Rust and PHP SDKs clear an agent's whole `multiagent` block in a Claude Managed Agents (beta) update. The block holds the agent's settings for handing work to other agents, and each form below is that language's version of `"multiagent": null`.

Go:

```go
Multiagent: param.NullStruct[anthropic.BetaManagedAgentsMultiagentParamsUnion]()
```

Java:

```java
.multiagent(Optional.empty())
```

Rust:

```rust
.multiagent(Nullable::Null)
```

PHP:

```php
requestOptions: ['extraBodyParams' => ['multiagent' => null]]
```